The same coding agent serves a bike-share startup in two places: an editor sidebar and a background job queue. In the sidebar, engineers like it when Claude Fable 5.1 pauses on "Shall I apply this?" In the queue, those pauses leave tickets half done, so someone wrote a script that answers "go ahead" automatically.

Both are one behavior. When nothing in the prompt pushes it to finish, Claude Fable 5.1 sometimes asks permission for a step that the original request already covered, or writes "Next, I'll …" and ends the turn without doing the step. A person then has to reply "continue." That rhythm suits pair programming and other human-in-the-loop work, but it leaves the model's full long-horizon capability unused. For the queue, a system prompt telling the model that the user isn't watching in real time and can't answer mid-task addresses the cause.